**Recovering from `redemption temporarily unavailable`**

`fallback_credit_token: redemption temporarily unavailable` is a 529 `overloaded_error` that calls for a plain resend. Submit the same request with the same token before the token's 5 minutes run out. The SDK retries this status automatically. The error belongs to fallback credit, a Claude Platform beta (`fallback-credit-2026-07-01`) in which a token from a refusal lets a retry on another model skip paying twice to cache the conversation.